Subagents in Claude Code are helpers that Claude can delegate work to. Claude can send a broad codebase search to the built-in Explore agent, and it can fork side tasks while fork mode is on, which is the default. The subagents it starts run in the background by default, so the main conversation keeps moving. Claude sometimes does the work itself; if you wanted a subagent in that case, ask for one in your prompt.